**Q: Am I supposed to provision the storage for a customer and then hand it over? I'm new to Enterprise Frontier Safeguards.**

When a customer holds their own bucket with Enterprise Frontier Safeguards (EFS) on Claude Platform, you don't create it. Your customer creates the bucket, in Amazon S3 or Google Cloud Storage, and they also create any key. Your organization has two jobs, in this order: register the customer's bucket, then link a workspace with EFS to that customer. When you connect the bucket, set the customer's user profile, because it can't be added later and a bucket without it can receive other customers' data.